Just before a meeting, the developer of a concert-ticket help assistant asks `/claude-api latency-optimize` to look at why replies lag. He hasn't said whether web or mobile traffic matters more. He worries about two outcomes: nothing gets done because of that open point, or test calls to the Claude API run up a bill.

Neither happens. Reading the code, fetching documentation and profiling where the time goes don't wait on an unanswered question. The workflow states the default it is assuming and starts, so he can correct the assumption when he sees the findings.

Money is treated differently. For any spend, the default is always "nothing billed", and timing runs against the API cost real money, so they need his yes. A budget he names in advance counts as consent for runs inside that amount and nothing beyond it.